`CLAUDE_AGENT_PROXY_BODY_TRUNCATED` is an environment variable, set to `1` or `0`, that Claude Code's self-hosted Agent Proxy gives to its request hook, the `request` executable that can block or answer requests. A value of `1` means the hook's copy of the body was cut at the `SELF_HOSTED_AGENT_PROXY_HOOK_MAX_BODY_BYTES` limit. The truncation applies only to the hook, and the proxy still forwards the whole body. If a hook rule reads the body, it should block a request that has this value.